**Questions and answers about the Dropbox connector for Claude**

*Where is it found, and what does it do?*
It is listed in the Claude marketplace. The Dropbox connector for Claude connects a user's Dropbox files directly to Claude so that searching, organizing, saving generated content and making sharing links can happen without moving between tools.

*Can Claude see files the user cannot?*
No. Existing Dropbox permissions stay in force, and Claude handles only the files to which the user already has access.

*Which tools deal with shared links?*
Three do: `create_shared_link`, `get_shared_link_metadata` and `list_shared_links`.

*Does it cover file requests as well?*
Yes, with another set of three tools: `create_file_request`, `get_file_request` and `list_file_requests`.

*How many tools are there in total?*
The Dropbox connector provides 19. In alphabetical order they are `check_job_status`, `copy`, `create_file`, `create_file_request`, `create_folder`, `create_shared_link`, `delete`, `download_link`, `fetch`, `file_preview`, `get_file_metadata`, `get_file_request`, `get_shared_link_metadata`, `list_file_requests`, `list_folder`, `list_shared_links`, `move`, `search` and `who_am_i`.

*How is the connector summarized in the marketplace?*
Its listing describes it as a way to "Search, organize, and take action on your Dropbox content."